Schools across a region subscribe to a lesson-planning tool built on the Claude API, and the company's own staff use the same organization to test new features. The CTO worries that misuse by one subscriber could shut out every teacher in exam week.

The concern is real: when end customers, the customers who reach Claude through your product, all arrive under one organization, one customer's usage can bring a restriction or ban on all of it. User profiles narrow that scope. They let Anthropic distinguish one end customer's traffic from other customers' traffic and from the company's own usage, so a restriction or ban can land on that single user profile rather than the entire organization.

To get there, the team creates a user profile for each end customer and includes its ID on every request made for that customer.